# Troubleshooting: common confusions when starting with Claude Managed Agents

**"I can't work out where to host the agent loop."**
You don't host it. Claude Managed Agents is hosted: the agent loop, the sandbox and the infrastructure are run by Anthropic. Your part is defining the agent.

**"Where did my agent's tool call actually run?"**
Check the environment config, which defines the sandbox. Managed Agents provisions a sandboxed container for each session (one run of an agent), and tools execute there. If the environment is `self_hosted`, the tools ran on your own worker instead.

**"I need tools to execute on my own machine, not in a container that Anthropic provisions."**
Use a `self_hosted` environment. It moves tool execution to a worker that you run.

**"I added a link to the onboarding command and the interview questions never came."**
That is expected. The bare command `/claude-api managed-agents-onboard` runs the interview, but a URL after the subcommand changes the path:

```
/claude-api managed-agents-onboard https://...
```

In this form the linked page is used in place of the interview. Remove the URL to get the questions.

**"The interview mentioned an API token but never asked me to enter it."**
Credentials are only flagged while the agent is being designed. They are collected once, at session setup, where `sessions.create()` binds them and a smoke test puts them to use.

**"Do I need a new environment config for every agent?"**
No. An environment config is reusable across agents, so several agents can share one.